The Claude 5-series models supported by Claude Managed Agents (beta) number thirteen, grouped here by family:

```
claude-fable-5    claude-fable-5-1    claude-fable-5-2
claude-mythos-5   claude-mythos-5-1   claude-mythos-5-2
claude-opus-5     claude-opus-5-5     claude-opus-5-6
claude-sonnet-5   claude-sonnet-5-5   claude-sonnet-5-6
claude-haiku-5-5
```

Fable, Mythos, Opus and Sonnet each contribute three IDs, and Haiku contributes one. In addition to these thirteen, Managed Agents supports `claude-mythos-preview`.